**Is Claude Sonnet 5.6 only a coding model?**

*Our team does spreadsheets, marketing drafts and the odd screenshot review. Everyone I know uses Claude Sonnet 5.6 for programming. Are we the wrong audience?*

You are within its intended range. Coding is one of three workload types that Claude Sonnet 5.6 is built for, alongside agent and enterprise work, and in each case the target is well-scoped tasks. Its typical uses include data analysis, content creation and visual understanding, which match your spreadsheets, drafts and screenshots. The other typical uses are bug fixes, targeted code generation and agentic tool use, meaning that the model calls tools while working through a task. Anthropic's one-line description of the model is "the best combination of speed and intelligence."